**I've rolled out plenty of enterprise software, but agents feel different. Does Anthropic's CISO session say anything about what other security leaders are doing?**

It does. One of the three learning topics in Anthropic's on-demand webinar "Secure the Advantage: A CISO's Guide to Agentic AI" is titled "Where your peers are landing." It covers what CISOs (chief information security officers) who are already deploying agentic AI at enterprise scale are prioritizing. The same topic looks at the patterns that separate thoughtful rollouts from the ones generating incidents. Anthropic says CISOs often have no peer benchmark to work from when approving agentic use cases. Jason Clinton, Deputy CISO at Anthropic, is the featured speaker.